Tired of updating a list of vineyard websites, a wine club's developer proposes deleting it. His agent reads producers' pages and runs scripts, and he knows it can open only links it has already encountered.

That rule is real: `web_fetch` in Claude Managed Agents (beta) opens only URLs that have appeared in the session. The Messages API applies a similar rule with a different list of sources. The rule lowers the chance that injected text builds a URL carrying private data, but it leaves gaps. End-user text, search results, fetched pages and custom tool results can all still add URLs, so a producer's page could introduce an unwanted one.

Keep `allowed_domains` on `web_fetch`. That list does not limit the `bash` tool, so also set the environment's `networking.type` to `limited`, with only the needed hosts in `allowed_hosts`, which then limits the web tools too.